**`reference.md`, `examples.md` and `scripts/helper.py`: how each is used**

`reference.md` and `examples.md` are examples of reference files in a Claude Code skill directory, the folder that holds a skill's `SKILL.md` instructions. Files of this kind are loaded into context only when needed: the first carries detailed API docs, and the second carries usage examples. `scripts/helper.py` is an example of a utility script, and it is treated differently. The script is executed, and it is not loaded into context.